**Decision guide: entity profile or graph query?**

Once a knowledge graph has been assembled, the Claude Cookbook guide "Knowledge graph construction with Claude" puts it to two uses. Both call `claude-sonnet-5-5` through the Anthropic Python SDK, and they serve different needs.

**Choose entity summarization when you need good content about one thing.** The prompt hands Claude an entity's name and type, the excerpts in which it appears, and its known relations in the graph. It asks for a factual summary of 2-3 paragraphs synthesized from those excerpts, 3-5 atomic key facts that trace back to them, and a time range. The summaries become the node content that you show in search results or feed to downstream question answering.

The guide does not profile every node. It picks the hubs, the three nodes with the highest degree in the NetworkX graph `G`, and stores each profile on its node:

```python
hub_nodes = [n for n, _ in sorted(G.degree(), key=lambda x: -x[1])[:3]]
for node in hub_nodes:
    profile = summarize_entity(node)  # calls Claude with the summarization prompt
    G.nodes[node]["profile"] = profile.model_dump()
```

**Choose a graph query when the answer is spread across documents.** Some questions need several facts linked in sequence, and no one document contains them all. This is multi-hop reasoning, which the guide calls the payoff of building the graph. "Which locations are connected to people who flew on Apollo 11?" is such a question: it runs from a mission to its people and then from those people to places.

As a rule of thumb, a request like "tell me about Kennedy Space Center" fits a profile, and a request about how entities connect through intermediate ones fits a query over the edges.